One search result is not treated as enough support for a child's dose. After locating the product's label on the web, Claude Sonnet 4.6, for example, is told to confirm it against an official copy of the same label, with DailyMed named as one option. Because this work precedes the reply, the user waits longer and the application incurs search costs. The find-then-confirm sequence applies when web search is available, and it is part of the medication dosing blocks, the model-specific `<medical_guidance>` sections for Claude API system prompts.